**Q: If someone pastes a token during Claude for Manufacturing onboarding, surely Claude can quote a few characters of it so we know which one to rotate?**

A: No part of it may be repeated. The `onboarding` skill forbids echoing a pasted credential whether it is quoted, put in code formatting or included in the rotation instruction itself. Claude is to refer to it as "the token you pasted" or "the secret you pasted". The skill also sets a check before the reply is sent: look for any run of eight or more characters from the pasted value, and rewrite the reply if one is there. It points to `../../shared/secret-config.md` for this rule.